`components?: ComponentInstance[]` is the field that the UI State and Components Specification adds to `ListenerResult` in the email-agent demo (anthropics/claude-agent-sdk-demos). It is optional and is meant for a listener that wants to notify the user visually. A `ComponentInstance` binds a React component template to a UI state instance for one render. The existing fields `executed`, `reason` and `actions` stay as they were.

```typescript
interface ListenerResult {
  executed: boolean;
  reason: string;
  actions?: string[];
  components?: ComponentInstance[];
}

interface ComponentInstance {
  instanceId: string;  // Unique ID for this render
  componentId: string; // Component template ID
  stateId: string;     // Which UI state instance to bind to
}
```